Packing lists pour into a toy importer's inbox by the hundreds before the holidays. The developer loops over the PDFs one call at a time, then uses string matching to dig item codes out of prose replies for the warehouse system.

Claude's PDF support combines with two other features here. Batch processing handles documents at high volume: the Message Batches API takes many PDFs in one request. Tool use lets Claude extract specific information from a document for use as tool inputs, which suits values like item codes and carton counts.

A batch in the Python SDK, with `pdf_data` as a base64-encoded PDF:

```python
import anthropic

client = anthropic.Anthropic()
message_batch = client.messages.batches.create(
    requests=[{
        "custom_id": "packing-list-1",
        "params": {
            "model": "claude-opus-5-6",
            "max_tokens": 1024,
            "messages": [{
                "role": "user",
                "content": [
                    {"type": "document", "source": {"type": "base64", "media_type": "application/pdf", "data": pdf_data}},
                    {"type": "text", "text": "List the item codes."},
                ],
            }],
        },
    }],
)
```